**How can I tell which host my Claude Managed Agents network settings refused? I don't want to guess what's missing from the allowlist.**

Read the response to the refused request, because it tells you. When code in a Claude Managed Agents (beta) cloud sandbox sends a request on port 80 or 443 to a host that the environment's networking settings do not allow, the response is a 403, and it names the blocked host. That behavior is defined for those two ports. Once you have the name, decide whether the agent really needs that host. If it does, put it in `allowed_hosts`, the list of hosts that a sandbox with `limited` networking may reach, as a bare hostname or wildcard pattern without a URL scheme, port or path.